Two routes in the public beta Anthropic Terraform provider identify the memory stores that the caller created. One filters the `anthropic_beta_bedrock_memory_stores` request so that only those stores come back, using an optional Boolean argument whose default is false. The other reads a flag on each returned item, true if the caller making the list request created the store and false if not. Both the argument and the read-only flag are named `created_by_me`.

```hcl
data "anthropic_beta_bedrock_memory_stores" "listing" {}

output "mine" {
  value = [
    for s in data.anthropic_beta_bedrock_memory_stores.listing.items : s.id
    if s.created_by_me
  ]
}
```